# Code review: a new description for a CSV Agent Skill

**Change under review:** the `description` field in the `SKILL.md` frontmatter of an Agent Skill that works with tabular data. Agents use this field to decide whether to load the skill.

```yaml
# Before
description: Process CSV files.

# After
description: >
  Analyze CSV and tabular data files — compute summary statistics,
  add derived columns, generate charts, and clean messy data. Use this
  skill when the user has a CSV, TSV, or Excel file and wants to
  explore, transform, or visualize the data, even if they don't
  explicitly mention "CSV" or "analysis."
```

**What the skill does.** "Process" told the agent very little. The replacement is more specific and names four capabilities: summary statistics, derived columns, charts and cleaning messy data.

**When the skill applies.** Here the change goes the other way and widens the scope. The old text mentioned CSV alone. The new text covers CSV, TSV and Excel files, and its final clause extends the skill to requests that never use the words "CSV" or "analysis." The second sentence opens with "Use this skill when," an imperative that tells the agent when to act.

**Formatting.** The value now runs over several lines, so it uses YAML's `>` block syntax: `description: >` sits on its own line and the text follows on indented lines beneath it. That is a valid way to write a multi-line description in `SKILL.md` frontmatter.

**Length.** Any optimized description has to be verified against the 1024-character limit in the Agent Skills specification before it is applied. This one is two sentences long and falls well below that ceiling. Repeat the count if later revisions add more contexts.

**Verdict:** approved.